**Why would a research coordinator in Claude Managed Agents need `web_fetch` if a cheaper agent already does all the browsing?**

It needs web access because it verifies sources itself. In the Claude Managed Agents (beta) research example, the worker does the bulk searching and reading, but the lead keeps verification and the final synthesis. Each agent's thread takes its tools from that agent's own config, so enabling web tools on the worker does nothing for the lead. The lead's toolset, passed to `client.beta.agents.create(...)` in Python, enables them explicitly:

```python
tools=[{"type": "agent_toolset_20260401",
        "default_config": {"permission_policy": {"type": "auto"}},
        "configs": [{"name": n, "enabled": True} for n in ("web_fetch", "web_search")]}]
```

Unlike the read-only worker's config, this `default_config` does not set `"enabled": False`. It sets only the `auto` permission policy, and `configs` switches on the two web tools.